**Dropping the static API key from a Foundry deployment of the Claude Office add-in**

A static `azure_api_key` is the usual credential when the Claude Office add-in connects directly to a Foundry resource. An admin who wants users to sign in under their own Microsoft Entra identities omits it and passes these keys to `build-manifest.mjs`, the manifest script in the `claude-for-msft-365-install` plugin:

```bash
azure_resource_name=<your-foundry-resource>
entra_sso=1
graph_client_id=<your-app-guid>
entra_scope=https://cognitiveservices.azure.com/.default
gateway_auth_source=entra
```

Should the API key remain in place next to `gateway_auth_source=entra`, it has no effect, since it is ignored. This arrangement is the add-in's keyless Foundry mode.